If an agent on Claude Managed Agents should find report formatting standards waiting in memory on its first run, pre-load them into the memory store, the beta collection of text documents that persists across sessions. Seeding is optional. In Python, create the store and then write a document to a path with `client.beta.memory_stores.memories.create`:

```python
store = client.beta.memory_stores.create(
    name="User Preferences",
    description="Per-user preferences and project context.",
)
client.beta.memory_stores.memories.create(
    store.id,
    path="/formatting_standards.md",
    content="All reports use GAAP formatting. Dates are ISO-8601...",
)
```